HIPAA readiness and zero data retention (ZDR) cannot coexist on a single first-party (1P) Claude API organization. An organization that needs HIPAA-ready production API usage and also needs ZDR for Claude Code has to use separate organization IDs for the two. Under Anthropic's Business Associate Agreement (BAA), Claude Code isn't an Eligible Service on a HIPAA-ready API organization, while Claude Code with ZDR on a 1P API organization is.